An ad copywriter for a team chat app wants punchy lines that take on a rival. Her drafts name a competitor, call her product the only one of its kind, and say what the other product cannot do.

These are comparative claims, which name or imply a competitor, and the marketing-claims-review skill in Anthropic's claude-for-legal product-legal plugin gives them heightened scrutiny, including research into the comparative advertising rules for the relevant jurisdictions and media before clearing. Its fix patterns fit her drafts. "Faster than Slack" needs head-to-head data she can defend, or it can become "faster than legacy chat tools" with substantiation. "The only platform that does X" is false if anyone else does X, so it becomes "The first platform to..." (if true) or loses the word "only". In place of "[Competitor] can't do this", she should show her own feature and let the viewer compare.